How many tokens did the organization use, and what did that cost? People in a Claude Console organization can look at the Console's Usage page and Cost page, which show what the organization uses and spends. A program that needs token usage and cost figures calls the Usage and Cost Analytics API. That API reports for Claude Console organizations and for Claude Enterprise organizations alike.